Claude Managed Agents (beta) carries two data handling statuses, one for zero data retention (ZDR) and one for HIPAA, and both read "Not eligible". They differ in whether an exception exists.

| Status | Value | Exception |
| --- | --- | --- |
| Zero data retention | Not eligible | Self-hosted Managed Agents under Legacy ZDR |
| HIPAA | Not eligible | None; applies to all Managed Agents sub-features |

The self-hosted Legacy ZDR case belongs to the ZDR row only.